Automatic retries during a key outage on Claude Platform end at one of two points: the key becomes available, or the batch expires. That behavior belongs to the Message Batches API when the key management service holding your customer-managed key (CMEK) is unreachable. On the Messages API, your application instead receives a 503 `cmek_key_unreachable` error and can retry the request itself. CMEK, your own key for encrypting workspace data, is reached through Enterprise Data Controls or the beta Enterprise Frontier Safeguards.